A solo founder's context file for Claude Code keeps getting longer. It describes functions anyone could read in the code, and it records a fix for a glitch that happened once last spring. She wants future updates to stop adding this kind of text.

The claude-md-improver skill, in the CLAUDE.md Management plugin of anthropics/claude-plugins-official, has a guideline for this. CLAUDE.md is the file holding Claude Code's project context, and when proposing updates to it Claude is told to "Keep it minimal" by avoiding four things:

- Restating what is obvious from the code
- Generic best practices already covered
- One-off fixes unlikely to recur
- Verbose explanations when a one-liner suffices

Her function descriptions match the first item and her old glitch matches the third. Conciseness is also one of the skill's six quality criteria, scored out of 15 in its report.